**Q: What does a finished memo from the commercial-legal vendor-agreement-review skill look like, top to bottom?**

The template in Anthropic's claude-for-legal repository starts with the work-product header and a title naming the counterparty and agreement type. Below that come the review date, the contract value and term, and "Our role: Customer." The sections then follow in this order:

1. Bottom line
2. Deal-breaker check, marked ✅ Clear or ⛔ Present
3. Issues by severity, grouped Critical → Low
4. Favorable terms
5. Missing provisions
6. Approval routing
7. Redline package

The last section is filled in only if requested, and it holds consolidated markup-ready language for all proposed changes.